**Agents only?**

*MCP tunnels on Claude Platform: Managed Agents feature, or can plain API calls use them too?*

Both work. On the Claude API, two APIs support MCP tunnels, the feature that links a workspace to private Model Context Protocol (MCP) servers inside your network:

| API | Status | Models |
| --- | --- | --- |
| Messages API | Research preview | All models |
| Claude Managed Agents | Research preview | All models |

Neither is further along than the other, and neither has a narrower model list. What differs is how you attach a server. With Managed Agents, you select the tunnel in the Claude Console and supply a subdomain and path. With the Messages API, you put the server's URL in the `mcp_servers` array through the MCP connector. Tunnels created through the Console are not available as connectors in claude.ai.